**A turn that pauses in the middle of a client tool call**

Suppose a Claude API response pauses after one finished tool call and partway through a second. The second call is incomplete, so the application neither parses nor executes it. The first call isn't answered yet either: its complete `tool_use` block goes back in the resuming request alongside the other complete blocks, with no `tool_result`. Results wait until `stop_reason` is `tool_use`. This handling applies to client tools on requests that enable the Resumable Messages beta.